A plain-text debug line printed to standard output breaks the rules for a Model Context Protocol (MCP) server running over the stdio transport, because only valid MCP messages are allowed on the server's `stdout`. The restriction is mirrored for the client, which is forbidden to put anything other than valid MCP messages on the server's `stdin`. Both are MUST NOT requirements in specification version 2026-07-28. Log text may go to the server's `stderr`.